**Surely I don't need Node.js for a pure Python MCP server?**

My whole MCP server project is Python, and I assumed `mcp dev` only needs my Python environment. A teammate says I need Node too. Is that right?

**Answer:** For the inspector, your teammate is right. The `mcp dev` command in the Python MCP SDK now starts version 2 of the MCP Inspector, the browser-based tool for testing and debugging MCP servers, and version 2 requires Node.js 22.19 or later. So before running

```bash
mcp dev mcp_server.py
```

make sure Node.js at that version or newer is installed, and activate your Python environment as well. Tutorials whose screenshots show version 1, such as the Claude Academy course "Building with the Claude API", picture an older interface than the one you will get.